Worried about running out of room, Leo keeps his requests to Claude Code as short as possible. He types "fix the signup bug" and then watches Claude open file after file of his nonprofit's website, trying to work out what he means.

Short and vague prompts backfire in Claude Code. Such a prompt looks smaller, but it costs more context in the long run. Context is Claude's finite working memory, and every file read takes up some of it. Without clear instructions, Claude has to explore the codebase more and do its own reasoning, which uses far more space than a detailed prompt would.

A specific version serves Leo better: "The signup form rejects email addresses containing a plus sign. The check is in the form's validation function. Allow plus signs and update the matching test."